A revenue operations analyst, Tomás, is puzzled. His team's weekly account check covers seven days, yet it lists a former customer advocate whose new job began two months ago. He suspects a broken date filter. The filter is working as the watchlist skill in the partner-built Common Room plugin (anthropics/knowledge-work-plugins) describes. In Common Room, `jobChangeDate` holds the month a contact's new role started. It is not the date on which the move was detected, and detection often comes weeks or months later. For that reason the skill's job-change query, on `memberJobChangedAt`, looks back 90 days even though the default window for account changes is the last 7 days. Tomás should read the date beside each move as the start of the role, and expect older start months in a weekly report.